**Keeping a non-Google client secret on the device**

Box, or any other identity provider whose client isn't a Google **Desktop app** client, can't have its secret stored in the Enterprise Admin Console. When a Claude Desktop managed MCP server configured there needs such a secret, the administrator uses device management to place a secret-printing script on each device, choosing a folder that only administrators can modify. Nothing but the script's location is saved in the console: its full path goes in **Client secret helper script**.